Think of an agent in Claude Managed Agents, with the beta async tools feature on, that has started a script (short code that calls tools) to make a payment and is then halted by a refusal. The script usually stays open even though the agent has halted. The budget and many errors have the same effect. Risky steps such as payments and deploys are where using async tools safely counts most. The term for this halt of the agent is a "stop."